An organization developer can sometimes connect a workspace to an OpenTelemetry destination in the Claude Console without holding the organization's admin role. Two conditions apply: the destination uses **Selected** coverage, meaning it gets spans only from picked workspaces, and the developer is a Workspace Admin in the workspace being added or removed. On Claude Platform on AWS, the IAM policy governs this instead, because that Console lacks the Workspace Admin role. Where the role exists, filter **Workspace** to the workspace and use the **More actions** menu in the destination's row.